**Finding each user's data before removing Claude Desktop on 3P**

Conversations and settings of Claude Desktop on third-party (3P) can live inside a user's `Claude_pzs8sxrjxfjjc` folder, so every Windows device gets inspected before its standard package comes off. The inspection uses an elevated session or the system account and covers all users, signed in or not. A single match means no removal and a call to the Anthropic representative. The administrator is looking for `C:\Users\<user>\AppData\Local\Packages\Claude_pzs8sxrjxfjjc\LocalCache\Local\Claude-3p` and `C:\Users\<user>\AppData\Local\Packages\Claude_pzs8sxrjxfjjc\LocalCache\Roaming\Claude-3p`.